Before spending anything on diagnosing a disappointing run, a developer using Claude Managed Agents (beta) can learn a good deal without triggering an agent turn. The breakdown of the job into phases is in `workflow_run.created`. What each thread was told at the outset is in its first input and, where the dynamic workflow defined the thread's agent, in that agent's `system`. This material is the recommended first read when improving a finished run's quality, cost or speed, ahead of the paid request for the workflow text.